A nonprofit may need more once its core volunteer documents exist. To attract volunteers, it can ask Claude for a one-page flyer, social media post templates, an interest form and presentation talking points. To measure effectiveness, it can request quarterly satisfaction surveys, an annual impact assessment, a retention metrics tracker and an improvement planning template. To add positions, it can have Claude write new role descriptions in the existing format. Claude Academy's volunteer management use case presents these requests as follow-up prompts, sent in the conversation where the system was created.